A downloader that sends every ID starting with `claude_file_` to the endpoint for `files` would misroute `requirements_tracker.xlsx` in the Claude Compliance API's documented example. That spreadsheet has a `claude_file_...` ID, yet the assistant message lists it under `generated_files`, beside `requirements_summary.csv`, whose ID begins `claude_gen_file_`. The user message's `files` array holds another `claude_file_...` ID, for `dashboard_mockup_v1.pdf`. Because one prefix spans two arrays in Get chat messages responses for Claude Enterprise chats, choose the content endpoint by array.